**Q: The escalation contact I give during ai-governance-legal setup is just recorded for reference, right? Nothing actually uses it?**

It is used. In Anthropic's ai-governance-legal plugin, the escalation answer collected by the cold-start interview feeds every skill's routing logic. `/use-case-triage`, `/vendor-ai-review` and `/reg-gap-analysis` all check the escalation matrix (the record of who signs off on matters needing someone more senior) before they tell you to hand something up. The interview explains that this is how the plugin knows when to say "you can handle this" and when to say "loop in [X]," where X is the person or role you named during setup.